**Is there a cheap way to find out where my Claude API spend goes before I start optimizing?**

Check whether your application already logs `response.usage`, the token accounting on each Claude API response, for every request. If it does, pull a representative day's worth of those records. They give you three things as measurements that you would otherwise have to guess: your prompt cache hit rate, the split between input and output tokens, and how much goes to thinking tokens. Because the requests have already been made, reading the logs costs nothing in API spend. Having them also changes how precisely you can state potential savings: with usage logs you can quote each saving as a percentage of the current bill, which a read of the code alone does not support.